Two founders are deciding which AI provider to base their company on. One argues that model quality settles it. The other wants to hear why an established customer chose its provider for reasons apart from the models.

Anthropic put that question to Michael Truell, co-founder of the AI coding platform Cursor, asking what made him decide to build on Anthropic, models aside. Truell said Anthropic's commitment to principles is well known on the safety side, but that it also extends to how the company serves customers. In his words: "From the start, there's been a commitment to really being a platform that folks can build lasting businesses on top of, and that comes from being principled." The founders note that this is Truell's own assessment, given in a customer Q&A that Anthropic published.